**`bash_20250124`: the current bash tool version**

`bash_20250124` is the current version of the Claude API bash tool, which lets Claude request shell commands that the developer's application runs. It needs no beta header. In the Python SDK, it goes in the `tools` list passed to `client.messages.create`:

```python
import anthropic

client = anthropic.Anthropic()

response = client.messages.create(
    model="claude-opus-5-6",
    max_tokens=1024,
    tools=[{"type": "bash_20250124", "name": "bash"}],
    messages=[
        {"role": "user", "content": "List all Python files in the current directory."}
    ],
)

print(response)
```

The version string is the value of `type`, while `name` is `bash`.